**Adding a Zoom Team Chat app to your own account**

Before building further, a developer needs to install the app on their account and may want to see how it looks in the marketplace. Installation takes two clicks, Add App Now followed by Allow, and ends with a redirect to the configured OAuth redirect URL. The marketplace view opens with Preview Your App Listing Page. The Zoom plugin's team-chat setup guide places both actions on the app's Local Test page.